An agent that must read `status.example.com` while its Claude Managed Agents environment denies network access by default needs that site named twice. The first mention is in the environment, where it also opens the host to the sandbox container:

```json
{
  "networking": {
    "type": "limited",
    "allowed_hosts": ["status.example.com"]
  }
}
```

The second mention is on the web tool itself (`web_fetch` or `web_search`), in the `allowed_domains` list of its `configs` entry in the agent toolset. If the aim is to exclude certain sites instead, that same entry takes `blocked_domains`.